Restricting the spend of one workspace, as opposed to the whole Anthropic organization, is possible on Claude Models on Google Cloud (Anthropic managed). In the Claude Console, set a limit on the workspace whose costs you want to hold down. Any workspace qualifies, with the exception of the Default Workspace, which doesn't accept its own spend limit.